A developer's data migration assistant copies tables for half an hour. She wants to tell Claude three things at different times: that the copy has begun, that it's halfway done, and how it ended.

Async tools on the Claude Messages API permit several results for one call and name them by timing. The first result is the one in the `user` message right after the call. Any later result for the same call is a late result.

Her "begun" message is the first result, sent as a running result: a `tool_result` block with `status: "running"`, which leaves the call open. The halfway notice is a progress update, meaning a late result that is also a running result. The outcome is a late result too, but without the running status it's a final result and ends the call.